A new hire at a consulting firm has cloned a repository of Claude examples and cannot tell where generated spreadsheets belong or where her own packaged instructions for Claude should go.

She is in the Claude Skills Cookbook, the `skills/` folder of Anthropic's anthropics/claude-cookbooks repository. Its project structure has five folders: `notebooks/` for the three Jupyter notebooks, `sample_data/` for financial datasets, `custom_skills/` for custom skills, `outputs/` for generated files and `docs/` for documentation. Skills are packages of instructions, code and resources for Claude, and `custom_skills/` has three subfolders: `financial_analyzer/`, `brand_guidelines/` and `report_generator/`. Alongside the folders sit `requirements.txt`, which lists the Python dependencies, and `.env.example`, the environment template. Generated files therefore belong in `outputs/`, and her own skills belong in `custom_skills/`.